**Q: Any Node 18 release is fine for the Claude Agent SDK for TypeScript, isn't it? Our build image has 18.12.**

That was true before version 0.3.311, when the minimum supported Node.js version was 18.0.0. Version 0.3.311 of the Claude Agent SDK for TypeScript raised the minimum to 18.14.0. Node.js 18.12 falls below that line, so your build image does not meet the requirement introduced in 0.3.311.

Update the image to Node.js 18.14.0 or newer before you upgrade the SDK to 0.3.311 or a later release. Check the other places where the agent runs as well, such as developer machines and production hosts, since any of them could be on an earlier 18.x release.